**I saved my last Claude Messages API body to a JSON file. Got a shell command to refresh the prompt cache from it?**

Use `jq` to set `max_tokens` to 0 and delete `stream` (a `max_tokens: 0` request can't stream), then pipe the result to cURL:

```bash
jq '.max_tokens = 0 | del(.stream)' last_request.json | \
  curl https://api.anthropic.com/v1/messages \
    -H "x-api-key: $ANTHROPIC_API_KEY" \
    -H "anthropic-version: 2026-10-21" \
    -H "content-type: application/json" \
    --data-binary @-
```

The headers must match the original call, so add its `anthropic-beta` header if it had one; otherwise beta-gated fields in the body are rejected. Run this within 4 minutes of the previous request's start to keep the 5-minute cache alive.